Setting Google Ads against Google Analytics 4 (GA4) involves several points of comparison: the conversion action, the event, the counting method, the interaction-date and conversion-date columns, attribution eligibility, and modeled inclusion. When that Google Ads versus GA4 comparison is the main job, the Claude marketplace plugin Attribution PPC & Organic - Automations.app provides a skill that compares each of these items, called attribution-ads-ga4.